A platform engineer maintains his team's internal setup guide for Claude Code. After upgrading, a colleague reports that the shell command the guide uses to change settings is gone, and that the developer library seems to have a different name.

Both changes came with Claude Code 2.0.0. That release "unshipped", meaning removed, the `claude config` command, so the guide's step needs to go. It also renamed the SDK: the Claude Code SDK became the Claude Agent SDK.

Two additions from 2.0.0 deserve a line in the updated guide. The `--agents` flag adds subagents dynamically. Pressing Tab toggles thinking on or off, and the choice is sticky across sessions, so it carries into the next session instead of resetting.